**`iss` validation in MCP clients**

`iss` is the issuer value that an authorization server supporting RFC 9207 returns with the authorization code. In Model Context Protocol (MCP) authorization, version 2026-07-28, for HTTP-based transports, the client must record the `issuer` from the validated authorization server metadata before it opens the browser. Before it exchanges the code, it must validate `iss` against that issuer, without normalizing either value. If the authorization server advertises support for `iss`, the client must reject a response that leaves it out.